**What do I have to pass in to archive an MCP tunnel certificate on the older Admin API route?**

The deprecated, beta Archive Tunnel Certificate endpoint of the Claude Admin API takes two path parameters, both strings. `tunnel_id` is the ID of the Tunnel, and `certificate_id` is the ID of the Tunnel Certificate. They fill in this path:

```
POST /v1/organizations/tunnels/{tunnel_id}/certificates/{certificate_id}/archive
```

For headers, it accepts `anthropic-version`, an optional string, and `anthropic-beta`. Existing integrations send `mcp-tunnels-2026-05-19` as the beta value, with the `org:manage_tunnels` scope, during the migration window. The endpoint will be removed when that window ends, so new work should go to `/v1/tunnels` on the Claude API.